**Clearing a saved counter in a Claude Code mod**

A number that a Claude Code mod saves to its persistent key-value store is still there after the user exits and restarts Claude Code on the same machine. Suppose a mod, which is a plugin with JavaScript hook code, keeps a button-press counter under the key `count` and loads it at session start with `$.store.get('count')`. Getting rid of that stored number takes a call from the mod itself, naming the same key: `$.store.delete('count')`.